`$rankFusion` is the native MongoDB stage behind hybrid search in the MongoDB Atlas cookbook for Claude Managed Agents, where it fuses vector and full-text results with reciprocal rank fusion. The stage needs MongoDB 8.0 or later. As of the cookbook's publication in June 2026, every current Atlas cluster, the free M0 tier included, was on 8.0 or later, so the version requirement held by default.